**Q: I've set up a few MCP servers before. I assume Vertiso Memory will want me to generate an API key and paste it into my client?**

It won't. Vertiso Memory, the memory plugin listed in the Claude marketplace, has no API key to paste. You connect by adding the server URL to your MCP client, and client registration and sign-in then happen in the browser. The condition to check is on the client side: according to its listing, Vertiso Memory works with any OAuth-capable MCP client, meaning one that supports OAuth sign-in. If your client supports OAuth, the server URL is what you add.